**Q: Walk me through it. After I call reg-gap-analysis, what is Claude told to do first, and what comes next?**

The first instruction is to read the team's practice profile, the file in which the ai-governance-legal plugin (anthropics/claude-for-legal) keeps its record of your AI governance:

```
~/.claude/plugins/config/claude-for-legal/ai-governance-legal/CLAUDE.md
```

Claude is told to confirm that two parts of the file are populated: the regulatory footprint, meaning what already applies, and the use case registry, meaning what AI is actually running. The skill then has Claude scope the regulation to see whether it applies. If it does, Claude is to extract the requirements, diff them against the current state recorded in that same file, and prioritize the gaps it finds.